**Reporting text from a custom tool in Go**

Suppose a test-running custom tool finishes and your application must tell a Claude Managed Agents session "All 42 tests passed." The Go SDK's beta types wrap that string twice. It becomes the `Text` of an `anthropic.BetaManagedAgentsTextBlockParam`, and a pointer to that block fills the `OfText` variant of `anthropic.BetaManagedAgentsUserCustomToolResultEventParamsContentUnion`. A slice of those unions is what the result's `Content` field takes.

```go
result := &anthropic.BetaManagedAgentsUserCustomToolResultEventParams{
    CustomToolUseID: "sevt_abc123",
    Content: []anthropic.BetaManagedAgentsUserCustomToolResultEventParamsContentUnion{
        {OfText: &anthropic.BetaManagedAgentsTextBlockParam{Text: "All 42 tests passed."}},
    },
}
```